**How far Claude cost projections have missed**

Projected costs for Claude model and effort combinations have been off in both directions: about 2× on the optimistic side and 2.8× on the pessimistic side in measured cases. With errors of that size, one projected number cannot show that a tier's low-effort cell is unable to come in under the next tier down's medium cell. This is why an eval-driven cost search's cost-plausibility screen does not rule out a tier on a bare point estimate.